**More than 80 callbacks in a Win32 Zoom Video SDK delegate**

All 80+ callbacks have to be implemented when a native Win32 app writes its delegate for the Zoom Video SDK, according to the partner-built Zoom plugin in anthropics/knowledge-work-plugins. Among them are one for joining a session and one for changes in users' video status, the latter receiving a video helper and a list of users:

```cpp
void onSessionJoin() override
void onUserVideoStatusChanged(IZoomVideoSDKVideoHelper* helper,
                              IVideoSDKVector<IZoomVideoSDKUser*>* userList) override
```

These overrides go in a class that inherits from `IZoomVideoSDKDelegate`.